A beta client for Claude Platform on AWS created without an explicit region looks for one elsewhere. The `AWS_REGION` environment variable comes first (in Java, only when `AwsBackend.fromEnv()` is called). `AWS_DEFAULT_REGION` is next in all SDKs other than Java. After those two, TypeScript and Rust consult the AWS config file. To avoid the lookup, set the region option: `aws_region` in Python, `awsRegion` in TypeScript and PHP, `AWSRegion` in Go, `.region()` in Java and Rust, or `AwsClientOptions.AwsRegion` in C#.